A data scientist named Priyanka wiped her laptop and lost the secret string for her team's Claude key. She asks the organization's administrator, Devon, whether he can pull the full value back out with a script.

Devon cannot recover it through Anthropic's Admin API endpoint Retrieve API Key. That endpoint, `GET /v1/organizations/api_keys/{api_key_id}`, requires an Admin API key and returns information about one key, but it never returns the key's secret value. The closest thing in its example response is a shortened hint showing only the beginning and end of the key:

```json
{
  "name": "Developer Key",
  "partial_key_hint": "sk-ant-api03-R2D...igAA"
}
```

That excerpt shows `partial_key_hint`, with the middle of the value replaced by dots. To get a key she can use, Priyanka goes to the API keys page in the Claude Console, where people view or create their own API keys.